**Q: When verification fails in the math-olympiad skill, does it report "no confident solution" straight away, or is there another attempt first?**

Another attempt comes first, and it is mandatory. Step 6d of Anthropic's math-olympiad skill, marked "not optional", says that after any ABSTAIN at the verify stage, one deep-mode agent (a single focused agent with no time limit) is launched automatically before the abstention goes into the output. That agent receives four things: the problem statement, the best partial proof from the tight-budget solvers, the verifiers' descriptions of what specifically didn't close, and an instruction that forbids web access and permits only bounded local computation. The abstention is written only if the deep agent also abstains.